# Worked example: one Claude Agent SDK run, with and without partial messages

Suppose an agent built on the Claude Agent SDK gets the prompt "List the files in my project", with `Bash` and `Read` allowed, and Claude responds with a sentence of text followed by a tool call.

**With partial messages enabled** (`include_partial_messages` in Python, `includePartialMessages` in TypeScript), your loop sees this sequence:

1. A `message_start` stream event opens the response.
2. `content_block_start` begins the text block, and `content_block_delta` events bring the text in chunks.
3. An `AssistantMessage` delivers the complete text block.
4. `content_block_stop` closes the text block.
5. `content_block_start` begins the `tool_use` block, and further `content_block_delta` events bring chunks of tool input.
6. A second `AssistantMessage` delivers the complete `tool_use` block.
7. `content_block_stop` closes it.
8. `message_delta` and then `message_stop` end the response.
9. The tool executes, and the next turn produces more stream events.
10. A `ResultMessage` carries the final result.

Steps 3 and 6 are easy to misplace. Each complete block arrives after its deltas and before its own `content_block_stop`, not after it. A handler that waits for the stop event and then looks for the finished block as the next message will miss it.

**With partial messages disabled**, every `StreamEvent` disappears from the run and all other message types remain. Steps 3, 6 and 10 still reach your code. So do common types such as `SystemMessage` for session initialization and, if conversation history gets compacted, a compact boundary message.